Halfway through reviewing a client prep document, an advisor at a small wealth firm notices a statement about a private fund that is credited to CAIS. She wants to look at the original page behind it and wonders why it was not already attached.

In Anthropic's Claude for Financial Advisors plugin, the page is not attached by default. An ordinary read of CAIS never shows the cited page. It only carries each citation and the session link into what it returns, and the document carries both. Showing the page is a separate step, governed by the file `providers/cais/cited-pages.md`, titled "Showing a page CAISey cited". Those rules apply when the advisor asks to see where something cited to CAIS came from, so she needs to ask Claude for that page directly.